**Q: I've had a long conversation about a feature and now I want real work items and code out of it. Which Matt Pocock's Skills commands cover that?**

Three commands in the Matt Pocock's Skills plugin, listed in the Claude marketplace, cover that ground:

```
/to-spec
/to-tickets
/implement
```

The first, `/to-spec`, takes a conversation and produces a formal spec from it. With `/to-tickets`, plans are broken into tickets that can be tracked. The `/implement` skill builds from specs and uses TDD, meaning test-driven development, as it does so. Before using any of them, run `/setup-matt-pocock-skills` once in the repo, since that step configures issue tracking and documentation paths.